**On call, and an EFS attach just came back with `storage_not_attachable`. Do I need to roll anything back?**

Read the error's `message` to find out. When an Admin API attach of an Enterprise Frontier Safeguards (EFS, in beta) bucket fails, `error.details.error_code` gives the cause. A failure with one of the documented attach codes, such as `storage_not_attachable`, `approval_required`, or `human_review_on_with_external_storage`, changes nothing unless the `message` lists changes that were saved.

Your code means that the bucket isn't activated, or that `external_storage_id` doesn't name External Storage (Anthropic's record of a bucket) in your organization. Activate the bucket or correct the ID, then resend. If the `message` gives another reason, contact your Anthropic account team.